**I wrote an MCP proposal. Can I add it to the review queue myself, and is there a submission window I need to hit?**

Submission to the Model Context Protocol (MCP) SEP review queue is done by a working group lead or a Core Maintainer, so unless you hold one of those roles, one of them submits it. A SEP is a proposal to change the MCP specification, and the queue is at https://voting.modelcontextprotocol.io/p/seps.

There is no submission window, because the queue accepts submissions year-round. Getting into the queue is not a promise, though: submitting a proposal guarantees neither review time nor inclusion in a release.